**Why "Always allow" is missing from a connector approval prompt**

In a Claude Enterprise conversation, Claude may ask for approval to use a connector tool and offer no "Always allow" choice. Checking the same tool in connector settings, the member finds that the personal approval menu contains only "Ask" and "Never." Both restrictions have one cause under role-based connector permissions: the member's role caps that tool at "Needs approval."